The attachments call, `GET /v1/compliance/apps/projects/{project_id}/attachments`, is the first step after the Claude Compliance API returns 404 for a text project document. It lists what is currently attached to the project, and a document that is not listed was deleted. When metadata is all you need, turn to the `claude_project_document_uploaded` activity record. It identifies who uploaded the document, when, and to which project, but it leaves out the document's name.